When a coding agent's task touches keyboard navigation, modal dialogs, WCAG conformance or accessibility in general (often shortened to a11y), and the `analyze` and `remediate` tools of the Axe MCP Server are available, Deque's Axe Accessibility plugin has a skill intended for that situation. Its description in the Claude marketplace says to use it whenever both things hold. That skill is `mcp-usage`.